fal Agent accepts creative goals written in natural language. Once a user has described a goal, the agent selects models, coordinates generation and iterates on the results, according to fal's listing in the Claude Marketplace. The listing names this capability "Create with natural language." fal Agent is a creative agent powered by Claude, with access to generative media models through fal's API.